**Why Claude forgets the knee injury**

Ruth plans her hiking trips with Claude. It recalls her favorite trails, yet she has to explain her knee injury again each time.

That gap is the default behavior of Claude's memory, the feature that carries context between chats. It doesn't store personal or sensitive subject matter such as health, race, ethnicity, religious beliefs, politics, gender identity and similar areas. A knee injury is a health topic.

Ruth can opt in by either of two routes. She can open Settings > Your Claude (Settings > Memory in the older Settings layout) and turn on Include sensitive topics in memory. She can also turn it on from the one-time notice that Claude shows in chat the first time it declines to save a memory because it referenced a sensitive topic. Saving applies only from that point forward, so she should mention the knee again afterward.